**Why an Opus 4.6 or Sonnet 4.6 session on Bedrock starts in auto mode**

An interactive Claude Code session with no permission mode, running Claude Opus 4.6 or Sonnet 4.6 through Microsoft Foundry, Amazon Bedrock, the Claude apps gateway or Google Cloud's Agent Platform, begins in auto mode. Claude Code 2.1.328 introduced this when it brought auto mode to those models on those platforms. On third-party providers, that release also brought plan mode and Bash prompts for the two models in line with newer models, so that they use and offer auto mode. To switch off both of these behaviors, use the setting named `disableAutoMode`.